Moving a terminal workflow to a cloud platform changes how the Anthropic CLI (`ant`) authenticates. Flags or environment variables do the configuring: `--aws-region` with `--aws-workspace-id` for Claude Platform on AWS, which needs `ant` 1.42.0 or later (newer still for `ant apply`), and `--google-cloud-project` with `--google-cloud-workspace-id` for Claude Models on Google Cloud (Anthropic managed). Those settings aren't guaranteed to win, because other credentials can take precedence over them. The step that drops out on both platforms is the browser-based OAuth sign-in, `ant auth login`.